Session resources in Claude Managed Agents come in three forms: files, repos and memory stores. They are attached at startup, when the session begins. A session is a stateful interaction with a pre-created agent, and resources are one of the things that belong to it, next to its vault IDs (references to MCP credentials) and its conversation (the event stream in and out).